For a meetup talk, a developer is comparing two ways to run the agent behind his board-game rules checker: in a hosted container, or on his own servers. A draft slide claims that the two options are identical when it comes to whether data is kept.

The slide needs a correction. Claude Managed Agents, which is in beta, is not eligible for zero data retention (ZDR). That includes its cloud sandboxes, the isolated Linux containers configured by `type: cloud` environments. There is one exception: self-hosted Managed Agents under Legacy ZDR. Self-hosted means running the sandboxes on your own infrastructure, and the exception covers that setup only under Legacy ZDR.

An accurate slide would read: cloud sandboxes, not eligible; self-hosted, not eligible except under Legacy ZDR. It could add that sessions are stateful resources whose transcripts persist until you delete them.